The Levels connector lets a user change their Levels data from Claude as well as read it. A user can edit or delete any Log, the Levels term for a logged entry such as a meal. The user can also answer check-ins, manage saved foods and recipes, and add lab results. Levels connects a continuous glucose monitor, food logs and lab results.